Product photos for an online furniture shop live on a web server, and the shop's developer plans to hand Claude the links so it can write descriptions. Before building anything, she checks how pictures have to be delivered.

For Claude on Google Cloud's Vertex AI, the Claude Academy course states that images can be included as base64 encoding only. Base64 represents a file's bytes as a text string. A link therefore does not serve as the image source: her code has to obtain the file, encode it, and put the string into an image block whose source type is `base64`. In Python:

```python
import base64

with open("image.png", "rb") as f:
    image_bytes = base64.standard_b64encode(f.read()).decode("utf-8")

image_block = {
    "type": "image",
    "source": {
        "type": "base64",
        "media_type": "image/png",
        "data": image_bytes,
    }
}
```

The encoded image can be at most 10MB.